After registering her team's plugin catalog from the command line, Mei, a data scientist, opens her settings and starts typing the same catalog in by hand. She assumes the command only downloaded files and that the settings entry is still her job.

The manual edit is unnecessary. In Claude Code, `claude plugin marketplace add` is the command for adding a marketplace, a place you install plugins from, and it writes to two locations. It puts the marketplace under `extraKnownMarketplaces` in her user settings, the key that declares which marketplaces should exist. It also writes the marketplace to disk, where Claude Code keeps what it has fetched under `~/.claude/plugins/`.

If Mei wants confirmation, her user settings are the place to check. The marketplace will already be listed under `extraKnownMarketplaces` there.